A developer at a ticketing marketplace builds a weekly Claude Code usage email. He passes Monday's date to the usage endpoint, expecting everything from Monday onward, and gets only Monday. He also notices that a session he just finished is missing from today's numbers.

Both observations match how the Claude Code Analytics API works. It aggregates by day, and the required `starting_at` parameter, a UTC date in YYYY-MM-DD format, selects that single day only. A weekly report takes seven dates, each requested separately:

```bash
curl "https://api.anthropic.com/v1/organizations/usage_report/claude_code?starting_at=2025-09-08" \
  -H "anthropic-version: 2026-10-21" \
  -H "x-api-key: $ANTHROPIC_ADMIN_KEY"
```

As for the missing session, metrics become available with up to a 1-hour delay, which exists for consistency. He can schedule the job at least an hour after the last UTC day of the week ends.